**The binding limit**

The binding limit is whichever part of the measuring budget constrains a measured latency search: dollars or minutes. Such a search weighs many speed changes to a Claude API workload on an eval, and its budget is agreed in both money and time. The plan states which of the two binds. Its price also stays open after the first calculation, because the plan is re-priced from what each stage actually cost.